The `anthropic-beta` header must carry the value `experimental-claude-tag-2026-10-21` on every request to the Claude Tag Create Bundle endpoint, `POST /v1/organizations/claude_tag/bundles`. The value is required because the endpoint is in beta. A Bundle, the thing that the endpoint creates, is a named set of access that Claude can use in Slack. In curl, the header is written like this:

```bash
-H 'anthropic-beta: experimental-claude-tag-2026-10-21'
```